**Reading a paused `bash` event, field by field**

The JSON below comes from the event stream of a Claude Managed Agents (beta) session whose `bash` tool is under the `always_ask` permission policy, which makes every call wait for your approval.

```json
{
  "type": "agent.tool_use",
  "id": "sevt_01def...",
  "name": "bash",
  "input": {
    "command": "pip install -r requirements.txt"
  },
  "evaluated_permission": "ask",
  "evaluation": {
    "type": "always_ask"
  },
  "processed_at": "2026-03-25T14:01:45Z"
}
```

- **`type`**: `agent.tool_use` is one of three event types that can announce a waiting call. The other two are `agent.mcp_tool_use` and `agent.custom_tool_use`.
- **`id`**: This value identifies the call in your answer. It goes into the `tool_use_id` field of a `user.tool_confirmation` event, next to `result` (`"allow"` or `"deny"`) and, when a refusal needs explaining, `deny_message`. One `events` request can hold several of these confirmations.
- **`name` and `input`**: They tell the reviewer which tool the agent wants and the command it would execute.
- **`evaluated_permission`**: This is the outcome of the permission check. Only `"ask"` accepts a confirmation, and confirming an event with any other outcome gets a 400 error. That covers calls the server denied under `auto`, which a client cannot override.
- **`evaluation`**: Its `type` names the policy behind the outcome. Two routes lead to `ask`: an `always_ask` policy, as here, or the `auto` policy (where the server evaluates each call) when the server reaches no determination.
- **`processed_at`**: This is the event's timestamp.

Parse `evaluation` leniently. A client should keep working when it meets an `evaluation` `type`, or a `reason_code` (the code that `auto` attaches to `ask` and `deny` outcomes), that it does not recognize.